Chat in a multiplayer mobile game produces a constant flood of short messages, and the studio wants each one labeled as friendly, spam or abusive before players notice a delay. Volume is huge, and every moment of waiting shows.

Claude Haiku 5.5 fits this profile on Claude Platform. It is the fastest Claude model and is meant for high-volume, latency-sensitive tasks. Pricing starts from $0.10 per input MTok and from $0.50 per output MTok, where an MTok is a million tokens; both numbers are starting prices. The studio selects it by passing `claude-haiku-5-5` as the model in a Messages API request, for example through the Python SDK:

```python
import anthropic

client = anthropic.Anthropic()
message = client.messages.create(
    model="claude-haiku-5-5",
    max_tokens=1024,
    messages=[{"role": "user", "content": "Label as friendly, spam or abusive: good game everyone"}],
)
print(message.content)
```